Onboarding a loan officer, bringing on a team member, adding or updating a state license, placing someone in a branch or region, and restructuring the org are all nCino Mortgage administration tasks that can be done by talking to Claude instead of clicking through the console. The plugin that offers administrators this route is nCino Mortgage Admin MCP, according to its Claude marketplace listing.